During testing of a sewing-pattern shop's sizing assistant, a developer fetches a SPIRE token by hand and saves it wherever is convenient. For production she wants it kept at one fixed path that the application can be told about.

spiffe-helper does this for Workload Identity Federation with the Claude API. It fetches a JWT-SVID (SPIRE's signed workload token) from the SPIRE Agent, writes it to a file, and refetches it before expiry. Her `helper.conf`:

```text
agent_address = "/run/spire/sockets/agent.sock"
cert_dir      = "/var/run/secrets/anthropic.com"

jwt_svids = [{
    jwt_audience       = "https://api.anthropic.com"
    jwt_svid_file_name = "token"
}]
```

The audience is always `https://api.anthropic.com`. The file is written under `cert_dir`, so directory and file name combine into the path that she sets on the application:

```text
ANTHROPIC_IDENTITY_TOKEN_FILE=/var/run/secrets/anthropic.com/token
```